An integration developer is writing the step that collects finished work after each company's earnings review and sends it on to the portfolio managers. She needs the exact file names and formats to look for.

In the Earnings Reviewer managed-agent template from Anthropic's `anthropics/financial-services` repository, the `note-writer` worker, the tier that holds the `Write` and `Edit` tools, produces two files in the `./out/` directory:

```
./out/note-<ticker>.docx
./out/model-<ticker>.xlsx
```

The first is the note, saved as a `.docx` document. The second is the updated financial model, saved as an `.xlsx` spreadsheet. In both names, `<ticker>` stands for the company's ticker symbol. The template's README recommends one session per ticker when covering many companies, so her step can build both paths from the ticker of each session.